**Which product do these published instructions belong to?**

"Is this block of instructions for our app?" asks a junior developer at a garden-planning startup. He has come across a text that Anthropic publishes for Claude Fable 5, and he wants to label it correctly in the team wiki before anyone draws conclusions about their planting-calendar feature, which calls `claude-fable-5` through the Claude API.

The text is the published Claude Fable 5 system prompt, and its scope is specific: it is the system prompt that Claude Fable 5 uses on claude.ai and in the Claude apps. An accurate wiki label would therefore read "system prompt used by Claude Fable 5 on claude.ai and the Claude apps."

For advice on writing the startup's own prompts, the closer match is "Prompting Claude Fable 5" at platform.claude.com/docs/en/build-with-claude/prompt-engineering/prompting-claude-fable-5, which gives model-specific prompting guidance for long-horizon and agentic work.